**Responses with no text on Claude Opus 5.6**

"Responses with no text" describes a Claude Opus 5.6 behavior in the Messages API. When the model delivers its answer by calling a tool, for example a tool that sends the user a message, the response it gives after receiving the tool result might contain no `text` block at all. The request has still succeeded. Code that reads the reply should confirm a `text` block is present before accessing it, instead of assuming every response includes one.